**Q: Our two-team dev hit the data team's small gateway cap and now can't do platform work either, even though platform has a larger cap. How do we fix that?**

Set a per-user cap for that developer in Claude apps gateway's spend limits. The gateway keeps one total and one cap per period for a developer, whichever team's model id a session runs on, and by default that cap is the lowest among their groups' caps. That is why the data team's lower figure blocked platform work too. A per-user cap keeps one team's lower cap from stopping the developer's work for the other team.